`text_editor_20241022` defined the starting command set of Claude's text editor tool when it was released on October 22, 2024. It gave Claude five commands for viewing, creating and editing files:

- `view`
- `create`
- `str_replace`
- `insert`
- `undo_edit`

The last of these was removed later, in `text_editor_20250429` on April 29, 2025.